A platform engineer is building an internal dashboard for agents that triage bug reports. He wants one row per session showing tokens in, tokens out, caching, tool activity, cost and running time.

In the beta Claude Managed Agents API, the `usage` object on a `session.usage` event supplies those columns as cumulative session totals:

- `input_tokens` and `output_tokens`: tokens consumed and generated across all turns
- `cache_read_input_tokens`: tokens read from prompt cache
- `cache_creation`: tokens used to create prompt cache entries, broken down by cache TTL
- `server_tool_use`: server-executed tool usage across all turns
- `list_cost`: cost at public list rates
- `active_seconds`: time with at least one thread running

All of these fields are optional, so the dashboard must handle a missing one. He fetches the events from `GET /v1/sessions/{session_id}/events` with `types[]=session.usage` and the header `anthropic-beta: managed-agents-2026-04-01`.